# Worked example: chat project usage per RBAC group

An administrator of a Claude Enterprise organization wants to see which RBAC groups used each chat project on 2026-03-10. The beta Claude API endpoint Get Chat Project Usage answers this through `group_by[]`, given a key with the `read:analytics` scope.

```bash
curl -G https://api.anthropic.com/v1/organizations/analytics/apps/chat/projects \
    -H 'anthropic-version: 2026-10-21' \
    -H "Authorization: Bearer $ANTHROPIC_API_KEY" \
    --data-urlencode "date=2026-03-10" \
    --data-urlencode "group_by[]=rbac_group_id"
```

Because the request grouped by `rbac_group_id`, the rows carry that field. They carry no `user_id`, which appears only under `group_by[]=user_id`. Those two are the only supported dimensions, any other returns 400, and the parameter takes at most 100 entries. Grouped rows page through `next_page` just as ungrouped rows do.

Suppose the group rows for one project add up to more than its ungrouped row. One member moved from a support group to a sales group at midday. The endpoint attributes a user to every group held at any point during the UTC day, so this member counts under both. Grouped rows are not an exclusive partition, and their sum can exceed organization-level totals.

Another row shows a null `rbac_group_name`. That happens when the group was deleted or its name could not be resolved, and `rbac_group_id` still identifies it.

To examine the sales group alone, the administrator copies its tagged id (`rbac_group_...`, the same spelling that the spend-limits API emits) into `filter[]=rbac_group_id:{id}`. A bare group UUID also works. The filter uses the same time-of-usage rule, so the member who moved is matched. Narrowing by project or person takes tagged ids: `claude_proj_...` for `project_id` and `user_...` for `user_id`.